**Q: One turn had `new_tab` followed by `list_tabs`. The tab inventory is identical for both, so I can drop it from the second result, correct?**

Keep it on both. In the Claude API's browser use tool (`browser_toolset_20260801`), every successful tab-management result (`new_tab`, `switch_tab`, `close_tab`, `list_tabs`) needs its own `browser_state` block, even when an earlier result in the same turn reported the same state. For these members the block is the result's entire `content`, and the API writes the text Claude reads.

For other changes in a batch of calls, placement follows timing: attach the block to the result of the call during which the change occurred. If Claude sends `left_click`, `type` and `key` together and the click opens a tab, the click's result reports it, not the final `key` result.